Kofi's team is retiring the namespace that hosted its Claude Managed Agents self-hosted sandboxes, and he wants a teardown sequence he can paste into a ticket.

Order matters for the `cma-sandboxes` chart, because its network policies confine running sandboxes and must outlast the last one:

```sh
# 1. Stop the dispatcher, so it makes no new sandboxes
kubectl -n cma scale deployment cma-dispatcher --replicas=0
# 2. Delete the warm pool and claims
kubectl -n cma delete sandboxwarmpool cma-sandbox
kubectl -n cma delete sandboxclaims --all
kubectl -n cma delete sandboxes --all          # gke only
kubectl -n cma get sandboxes,pods,pvc          # repeat until empty
# 3. Uninstall the release
helm uninstall cma --namespace cma
# 4. Delete the namespace
kubectl delete namespace cma
```

The `delete sandboxes` line applies only on `gke`. Kofi repeats the `get` check while garbage collection runs, and moves to step 3 when it prints `No resources found in cma namespace.`